`x-api-key` and `anthropic-version` are the two headers that a request to the Access Transparency transparency log (beta) sends, the same as any Compliance API request. The first holds your Compliance Access Key. In addition, your organization must have the Compliance API enabled. This curl command fetches the latest signed checkpoint:

```bash
curl --fail-with-body -sS \
  "https://api.anthropic.com/v1/compliance/transparency_log/checkpoint" \
  -H "x-api-key: $ANTHROPIC_COMPLIANCE_ACCESS_KEY" \
  -H "anthropic-version: 2026-10-21"
```